A wealth advisor has a client meeting on the electric utilities industry and wants to explain what is pushing it forward and what could hold it back. The `sector-overview` skill, part of the market-researcher plugin in Anthropic's anthropics/financial-services repository, covers this under Key Trends & Drivers within its market overview step. It asks for secular tailwinds, meaning long-running forces in the sector's favor, and limits them to 3-5 major trends. Alongside those it covers headwinds and risks, technology disruption vectors, regulatory developments, and M&A activity and consolidation trends. A report built this way gives her both the favorable and the unfavorable forces to discuss. The repository notes that nothing in it constitutes investment advice and that outputs are drafts for review by a qualified professional.